Zoom Whiteboard for Claude, a plugin in the Claude marketplace for creating and managing Zoom whiteboards, has four tools for a whiteboard's collaborators. With them Claude can add collaborators to a whiteboard, get the collaborators of a whiteboard, update a collaborator, and delete a collaborator. The four tools are:

```
add_collaborators_for_a_whiteboard
get_collaborators_of_a_whiteboard
update_a_whiteboard_collaborator
delete_a_whiteboard_collaborator
```